Before or after inference? For a Claude Enterprise organization, the answer identifies the feature. If the work is done while the user's prompt is still waiting and the model hasn't started, it is inline work, and it belongs to Inference hooks. If the work is done once the conversation activity has already occurred, it belongs to the Compliance API, which operates after the fact and doesn't stand between the prompt and the model.